A skincare marketer starts from a grainy bathroom selfie because it looks real. He asks for a serum bottle to be added and gets back a polished stranger in smooth light.

The QuickDesign skill (`quickdesign` plugin, anthropics/claude-plugins-community) describes this failure in Nano Banana 2. A prompt opening like "Compose a vertical 9:16 UGC selfie frame using two reference images..." makes the model render a fresh AI-looking image inspired by `@Image1`, the first reference, instead of modifying its pixels. Identity is approximated, and the original lighting, grain and lo-fi authenticity are gone.

For UGC (user-generated-content style) images, the skill says to default to edit-style prompts such as `Edit @Image1: add ...` or `Take @Image1 as-is and only change ...`. It also says not to re-list scene details already shown in the reference, and to strip quality-upgrade phrases like "photo-realistic", "studio quality" and "8K", which trigger regeneration.